**Questions and answers: audit log types and write permissions on Claude Models on Google Cloud (Anthropic managed)**

*Which audit log types exist?*
The Google Cloud service behind Claude Models on Google Cloud (Anthropic managed) is `claude.googleapis.com`, and it has two: Data Access and Admin Activity.

*Which type applies to a given route?*
Data Access is the default unless a route group is documented differently. Messages, Message batches, Models, Files and Skills routes all follow that default.

*Is deleting a skill version Admin Activity, since it changes something?*
No. `DELETE /v1/skills/{skill_id}/versions/{version}` is a Skills route, so its type is Data Access.

*Which IAM permission does that deletion need?*
It needs `skills.update`, the same permission that authorizes creating a version with `POST /v1/skills/{skill_id}/versions`. Neither `skills.delete` nor `skills.create` applies to versions. The first is for `DELETE /v1/skills/{skill_id}` and the second for `POST /v1/skills`. The Admin and User roles hold all three.

*Who can cancel a message batch?*
Among the predefined roles, Admin and User can. `POST /v1/messages/batches/{message_batch_id}/cancel` has its own permission, `messageBatches.cancel`. Those same two roles hold `messageBatches.create` for `POST /v1/messages/batches` and `messageBatches.delete` for `DELETE /v1/messages/batches/{message_batch_id}`.

*Can someone with the Viewer role see which batches exist?*
Yes. `GET /v1/messages/batches` is authorized by `messageBatches.list`, which Viewer holds along with User and Admin. A Viewer who spots an unwanted batch in that list has to ask a User or Admin to cancel or delete it.